**We run the Claude Office add-ins through Bedrock. Where do I block labels?**

*I went looking for the sensitivity label list in Claude Organization settings. Is that the right place for an Amazon Bedrock setup?*

It isn't. Choosing blocked Microsoft Purview sensitivity labels in Claude Organization settings is the route for Enterprise plan members who sign in with an account in their Claude organization. If Claude for Excel, PowerPoint, Word, and Outlook connect through Amazon Bedrock, Google Cloud Vertex AI, Microsoft Foundry, an API key, or a gateway, use `access_policies` instead. A third case has its own location: an organization that manages the add-ins from the Enterprise Admin Console sets document access policies on that console's Office Agents page.